**The surprise Zapier bill gotcha**

The build-connector skill in Anthropic's Small Business plugin counts "a surprise Zapier bill" among the failure modes it calls gotchas. Zapier bills per task, the skill notes, so a connection built through it can carry a cost. In the skill's illustration, an owner discovers a USD 70 monthly charge and blames the integration, and the skill's verdict is that the owner is right to do so.